Strong-model label review is a periodic check on an eval used with the Claude API. A strong model reads three things: the cases, the rubric (the scoring criteria) and a few graded transcripts. It is then asked where a reasonable person would disagree with the label. In the eval health checklist, which audits large case sets in three tiers, the tier-3 auditor is the scaled-up version of this review, so the periodic check is the same idea at a smaller size.